**`lead_agent`: a Python definition with two subagents**

`lead_agent` below is a Claude Managed Agents (beta) agent created with the Python SDK on `claude-opus-5-6`. It lists two subagents by ID, so `reviewer_agent` and `test_writer_agent` have to exist before this call runs. The `system` string is shortened here.

```python
lead_agent = client.beta.agents.create(
    name="Engineering Lead",
    model="claude-opus-5-6",
    system="...",
    tools=[{"type": "agent_toolset_20260401"}],
    multiagent={
        "type": "multiagent_20261001",
        "subagents": {
            "type": "enabled",
            "predefined_agents": [
                {"type": "agent", "id": reviewer_agent.id},
                {"type": "agent", "id": test_writer_agent.id},
            ],
        },
    },
)
```

Amazon Bedrock accepts only the `coordinator` type, so this `multiagent` block doesn't apply there.